As a shortcut, a campus bookstore's stock bot pastes each database row into a plain chat message that begins "Here is what I found". The developer wants Claude Opus 5.6 to treat the row as the answer to its own lookup and think it over.

On the Messages API, interleaved thinking lets the model reason about a returned tool result. The request carries three messages: the question, the assistant's `tool_use` block with any thinking blocks from that response, and a user message holding the `tool_result`. The same ID appears in both blocks. In Python:

```python
tool_use_id = "toolu_01D7FLrfh4GYq7yT1ULFeyMV"

messages = [
    {"role": "user",
     "content": "Will product MUG-7 sell out before a reorder lands?"},
    {"role": "assistant", "content": [
        # plus any thinking blocks from this response
        {"type": "tool_use", "id": tool_use_id,
         "name": "get_record", "input": {"id": "MUG-7"}}]},
    {"role": "user", "content": [
        {"type": "tool_result", "tool_use_id": tool_use_id,
         "content": "stock: 140, sales by week: 20, 35, 61, "
                    "suppliers: SUP-2, SUP-5"}]},
]
```